**What Canopy fills in and remembers**

An issue key such as MFP-1 is not typed by hand: it is generated from the project key (MFP) and a counter. When the create modal opens, focus goes to the summary field and the project used last time is remembered, while the current user becomes the reporter automatically. Sort, filter and group preferences for views also persist. The Canopy build plan lists these under smart features. That document, `prompts/canopy/BUILD_PLAN.md`, specifies a JIRA-like app and belongs to Anthropic's archived `riv2025-long-horizon-coding-agent-demo` repository.